**Public link for a chat on the Claude Team plan?**

On Claude Team. I want a link to a chat that someone outside our company can open. Possible?

Not on that plan. A public link, which lets anyone who has it view a snapshot of a Claude chat, is offered on the Free, Pro, Max, and Ultra plans. Members of Team and Enterprise plans can't create one. On those two plans, sharing stays inside the organization: a shared chat is visible only to people who belong to the same organization and are signed in. An outside person wouldn't be able to see it.